A newly hired CTO, Elena, has to tell the board whether paying for Claude Code is worth it. Nothing is being measured yet, and she wants a short list of steps to start from.

Kashyap Coimbatore Murali's Claude Code ROI guide, in the anthropics/claude-code-monitoring-guide repository, ends by saying that measuring return on investment doesn't have to be complicated, and it names four key steps.

1. Enable telemetry immediately. Even console output gives basic insights.
2. Set up Prometheus for real measurement. Its dashboards and queries unlock the full picture.
3. Track both cost and productivity metrics, because both sides of the ROI equation are needed.
4. Use automated reporting for regular reviews, letting Claude generate the insights from the data.

For Elena, step one can happen today with `CLAUDE_CODE_ENABLE_TELEMETRY=1` and `OTEL_METRICS_EXPORTER=console`, the settings the guide uses for a quick verification.